**Backlog triage: five feature requests for an internal tool built on the Claude Admin API**

The tool uses the Python SDK's `client.beta.organization` accessor to manage an Anthropic organization. Each request was checked against the methods listed for its resource.

**"Issue a new API key from the tool."** *Declined.* The API keys resource (`/v1/organizations/api_keys`) lists only `list` and `update` on `client.beta.organization.api_keys`. The CLI form, `ant beta:organization:api-keys list|update`, has no `create` either.

**"Put an edit form on every resource."** *Partly accepted.* Organization members (`users`), workspaces, workspace members and API keys have `update`. Service accounts, federation issuers and federation rules list just `create`, `list` and `archive`, and they take an `org:admin` bearer token in place of an API key.

**"One add-person button for the organization and for workspaces."** *Split in two.* `client.beta.organization.workspaces.members` has `add`, together with `list`, `update` and `remove`. `client.beta.organization.users` offers `list`, `update` and `remove` without `add`. Organization invites live separately on `client.beta.organization.invites`, whose methods are `create`, `list` and `delete`.

**"Delete unused workspaces."** *Accepted under a new name.* A workspace is retired with `client.beta.organization.workspaces.archive` (CLI: `ant beta:organization:workspaces archive`). Its remaining SDK methods are `create`, `retrieve`, `list` and `update`.

**"Validate a customer-managed encryption key (CMEK) by shelling out to `ant`."** *Accepted through the SDK.* `client.beta.organization.external_keys` provides `validate` beside `create`, for `/v1/organizations/external_keys`, while no `ant` command is listed for external keys.